# Worked example: a flight booking that recovers after one error

This example follows the exchange that Model Context Protocol (MCP) proposal SEP-1303 (created 2025-08-05, status Final) uses to show how a server should report input validation failures. The server exposes a tool named `book_flight`, which expects a departure date in dd/mm/yyyy format that lies in the future. The current date is 08/08/2025.

**Step 1.** The model submits a date that is well formed but already over:

```typescript
method: "tools/call",
params: {
  name: "book_flight",
  arguments: {
    departureDate: "12/12/2024"
  }
}
```

**Step 2.** Validation fails on the server. Its JSON-RPC response contains a `result` and no `error` member:

```typescript
"result": {
  "content": [
    {
      "type": "text",
      "text": "Dates must be in the future. Current date is 08/08/2025"
    }
  ],
  "isError": true
}
```

A tool result marked `"isError": true` is a Tool Execution Error. Errors of this kind are forwarded to the model, so the model can read the validation message and understand what went wrong. The text carries two pieces of information: the rule that was broken and today's date.

**Step 3.** With both pieces in its context window, the model in the example issues a corrected call:

```typescript
method: "tools/call",
params: {
  name: "book_flight",
  arguments: {
    departureDate: "12/12/2025"
  }
}
```

Only the year changed, from 2024 to 2025, and the date now satisfies the rule.

SEP-1303 records the design as it was accepted. Because the protocol may have changed after finalization, the current MCP specification and its changelog are the authority for implementers.